**A customer wrote to our Claude bot in Portuguese**

*Funny thing happened: a Brazilian customer messaged our English support chatbot in Portuguese and got a Portuguese answer. Was that a fluke, or can we lean on it?*

That is expected. Multilingual support is available on every Claude model, and one customer support chatbot built on Claude can serve customers in many languages. Models such as Claude Opus 5.6 infer the response language from the conversation, which explains the reply your customer got.

For production, make the behavior deliberate. State the target language explicitly in the system prompt, and if customers choose their language at runtime, interpolate that choice into the prompt. Test the chatbot in Portuguese and in each other language you plan to offer, since performance varies by language.